A Data Processing Agreement (DPA) can satisfy GDPR in full and still miss GLBA, HIPAA or COPPA requirements, and a fintech, healthtech, edtech or kidtech counterparty will notice. The gap arises because federal sectoral law often sets a second floor, separate from GDPR and state consumer-privacy law, and a generic DPA playbook does not include it. That is the argument behind the federal sectoral overlay check in dpa-review, a skill of the privacy-legal plugin in Anthropic's claude-for-legal repository on GitHub. Claude is instructed to ask first whether federally regulated data categories are involved, and only then to walk the terms.